# Glossary: identifiers and credentials in Linked billing

Several IDs and tokens are in play when a product bills Claude API usage to its customers through Linked billing (Claude Platform OAuth, beta). Each entry says what the item does.

**Operator service account.** Your own identity. Your back end sends each request for a customer as this account, and such requests do not involve the customer's OAuth tokens.

**`anthropic-user-profile-id`.** The request header that holds the customer's user profile ID, such as `uprof_01HV9Z`. It adds the request to that profile's usage regardless of who is charged. With an SDK, you pass the user profile parameter and the SDK writes the header.

**Payer.** Either you or the linked customer, selected separately for each request. An organization that Anthropic has limited to billing customers has no such choice and must bill the customer.

**`connection_id`.** The ID of the link between a customer's Claude organization and one of your user profiles, returned by the code exchange that follows approval. Keep it on the customer's record so that your back end is able to end the connection later. The response that delivers it does not identify the linked organization.

**`access_token`.** A token that belongs to the customer and is distinct from your service account's token. It can bill that one customer only, for up to 1 hour.

**`refresh_token`.** A token for obtaining new access tokens, issued only when the approval requested the `offline_access` scope. If you lose it, the only way to get it again is to unlink the customer and have them link again.

Both customer tokens are secrets, and the exchange returns them once. Save them even if all billing runs through the service account today, because a separate credential for each customer requires them.